A certification-prep company asks Claude Opus 4.6 for a complete bank of electrician practice questions with worked answers, around 200K tokens in one piece. Its developer's live requests can never return that much.

The ceiling they hit is 128K output tokens, which is the limit of the synchronous Messages API. Claude Opus 4.6 can go further through the Message Batches API, where a beta allows up to 300K output tokens. The developer submits the job as a batch and includes this beta header:

```
output-300k-2026-03-24
```

Both parts matter: the larger limit belongs to the Message Batches API with that header, and synchronous calls stay at 128K. A 200K question bank fits under the 300K maximum. Batch requests on Claude Opus 4.6 are also discounted 50% on input and output.